**Four CTE-based patterns compared**

The `sql-queries` skill in Anthropic's data plugin, published in the knowledge-work-plugins GitHub repository, builds four of its common patterns on CTEs, the named subqueries that follow `WITH`. They differ in purpose and in the expression that does the main work.

| Pattern | Purpose | Central device |
|---|---|---|
| CTEs for Readability | Break an analysis into commented steps | `base_users`, `user_metrics`, `summary` |
| Cohort retention | Count users active in later months | `COUNT(DISTINCT CASE ... END)` |
| Funnel analysis | Measure conversion between steps | `MAX(CASE ... END)` flags |
| Deduplication | Keep the newest record per key | `ROW_NUMBER()` |

The readability pattern moves from a base population to user-level metrics, using a `LEFT JOIN` to events with `COUNT(DISTINCT ...)` and `SUM`, and then to a summary. Its last line is only `SELECT * FROM summary ORDER BY total_revenue DESC;`.

Cohort retention groups by month. `DATE_TRUNC('month', first_activity_date)` sets each user's cohort, monthly activity is left-joined on `user_id`, and the output holds cohort size and retained users for months 0, 1 and 3. Month 1 is `COUNT(DISTINCT CASE WHEN a.activity_month = c.cohort_month + INTERVAL '1 month' THEN a.user_id END)`.

Funnel analysis groups by `user_id` instead. A flag such as `MAX(CASE WHEN event = 'page_view' THEN 1 ELSE 0 END) as step_1_view` marks each step, and the flags are then summed. Conversion looks like `ROUND(100.0 * SUM(step_2_start) / NULLIF(SUM(step_1_view), 0), 1)`, in which `NULLIF` prevents division by zero.

Deduplication uses no `GROUP BY`. A CTE named `ranked` computes `ROW_NUMBER() OVER (PARTITION BY entity_id ORDER BY updated_at DESC) as rn`, and `SELECT * FROM ranked WHERE rn = 1` returns the most recent row for each key.